Tobias, a computer science student, finished the "Build your first MCP server for Claude" quickstart last weekend. His `roll_dice` tool works, but it returns a line of text, and he wants pictures of dice and something to click. He has put it off because he assumes a visual interface means a separate frontend project with a bundler.

The MCP Apps quickstart in the Claude docs, "Add an interactive UI to your MCP server", is the next step for him. An MCP App is interactive UI that an MCP server renders inside a Claude conversation. The quickstart gives the same `roll_dice` tool a small UI that draws each die and has a **Roll again** button. It adds about 50 lines of JavaScript and HTML to the `server.mjs` he already has and uses no build tooling. It assumes the first quickstart's server is on his machine, in the `mcp-quickstart` folder.